Developers who would like to avoid hand-writing a check of `evaluated_permission` for every custom tool call in Claude Managed Agents (beta) can let the SDK do it. That field reports whether a call is allowed, denied or waiting for approval. The minimum versions are 2.17.0 for the Go SDK, 2.16.0 for the Python SDK and 1.16.0 for the TypeScript SDK. From those releases on, both the tool runners and the environment workers act on the outcome.